In Claude Tag, a Bundle credential is a stored secret for an outside service that is added to Claude's requests as they go out. Claude issues an HTTPS call to the host, for instance `curl` against `billing.example.com`. Claude Tag lets the call through and attaches the secret, or an access token that it obtains with the secret. Claude Tag does not pass the secret to Claude. One gap remains: Claude reads what the service sends back, so a service that repeats the secret in a response exposes it. These credentials are managed with the Claude Tag API, a beta limited to Claude Enterprise organizations.